**If I bail out of a stream the moment I see a refusal, will the Claude thread helper be left in a weird state?**

It won't. Once a stream has shown `stop_reason: "refusal"`, you can stop reading, and the SDK helper for message threads (beta on the Claude API, header `message-threads-2026-08-12`) counts that turn as a refusal.

Refusals are all handled the same way. A response with `stop_reason: "refusal"` reaches you as usual, but the helper discards the turn and takes back the messages you passed to that call. Your next turn opens a new thread, using a create request built on the conversation as it stood before the refused turn. Continuing the old thread is the wrong move because the API might already hold the refused turn, and a continue request can't remove it.